An IT administrator at a design studio looks after Macs of mixed ages. Some run macOS 12, some macOS 13, and the rest macOS 14 or newer. Staff want to call up Claude with a keystroke, and a few want to speak their questions, so she needs to know which machines qualify.

The feature is quick entry in Claude Desktop, and it has two version thresholds. Quick entry itself, which covers starting chats, taking screenshots and sharing windows, requires macOS 12 or later. Its voice dictation requires macOS 14 or later, so the macOS 12 and 13 machines get everything except dictation.

On every machine, Claude Desktop must be installed and running. It can sit in the background with no window visible, but the shortcuts won't work if someone quits the app.